**Q: Simplest setup for hill-climbing my Claude app seems to be pointing the analysis subagent at the `traces/` folder. Good enough?**

Don't do that. The eval runner writes a trace for every case, so `traces/` also holds the held-out test transcripts, which the analyzer subagent that proposes changes must never see. List the exact files from the previous round:

```
vN/traces/<id>_rep<k>.json
```

Include only the paths whose `<id>` appears in `_state.json.train_ids`, the recorded list of train-split case IDs. Copying those files to a scratch directory works too. Also tell the analyzer explicitly not to read anything else under `traces/`.